The computer use tool on the Claude API can run on either side, client or server. In the client-side, self-hosted form, the developer runs the environment. In the server-side form, the environment is Anthropic-hosted. Either way, the tool lets Claude work with GUIs, web apps and other visual interfaces, which it does by taking screenshots and issuing mouse and keyboard commands.